Developer API keys on the Claude API have a type and a scope, and together these decide which workspace a request runs in. A key is scoped either to one workspace or to the organization. With an organization-scoped key, each Claude API request sends a workspace ID header to choose its workspace. These key types aren't used on Claude Platform on AWS or on Claude Models on Google Cloud (Anthropic managed), where the request itself names the workspace.